# Misconceptions about measuring a hill-climb

Teams that iterate on a Claude-powered app against a fixed eval usually split the cases into *train*, whose transcripts may be read, and held-out *test*. Four beliefs about this process are common and wrong.

**"The baseline only needs the train cases."** The baseline is the unmodified app run across the full set, at whatever number of repetitions per prompt was chosen. Its result is recorded twice, in `baseline/` and in `_state.json`.

**"Once recorded, the baseline number is good forever."** Identical code often drifts by a few points between measurement days. If time or an environment change has come between the baseline and a round, score a no-change control next to the candidate and gate the candidate against that control. The old number is stale.

**"The session running the loop should skim transcripts to choose better changes."** It should not read them at all. For choosing changes, the outer session sees scores only. Reading is delegated to one fresh analyzer subagent per round, spawned with the Claude Code Task tool. A new subagent each time keeps transcript content from piling up in the outer session's context, and because whatever proposes changes sees nothing but train, held-out test cases cannot leak into a change.

**"The report is useless until round 1 finishes."** The report builder exists in a full and a lite version, and either can be pointed at the flow directory as soon as the baseline is done. Expect a reduced view: while there is just one variant (only `baseline/`, or `_state.json` not yet written), the full viewer offers the Evals and Transcripts tabs and automatically hides Summary until a second variant arrives.